Firing 4 candidates for each of 8 rows in parallel means about 160 Canva API calls in 90 seconds, and in one bad example it ends in `RATE_LIMIT_EXCEEDED` on post 5. An owner who runs out of quota mid-campaign has no clear way to recover. To avoid this, Claude shows a budget at Step 4 before generating: rows multiplied by candidates, total designs and estimated calls, then a question on whether the default of 3 candidates per row is acceptable. Anthropic's social-content-engine skill, in the small-business plugin, requires this pre-flight budget.